What a Plugin version contains, how its content scan came out and who created it all appear in nested JSON, shown here with sample values:

```json
{
  "components": [
    {"description": "description", "name": "review-pr", "type": "skill"}
  ],
  "content_scan": {
    "assessment": "warn",
    "reason": "credential_exposure",
    "status": "completed"
  },
  "created_by": {
    "email_address": "user@example.com",
    "type": "user_actor",
    "user_id": "user_01WxYzAbCdEfGhJkMnPqRsTu"
  }
}
```

The three fields, `components`, `content_scan` and `created_by`, belong to a PluginVersion object returned by List Plugin Versions. That endpoint is in the Claude Plugins API, which is offered to Claude Enterprise organizations only and not where HIPAA readiness is enabled.